**Getting an audit without a diff**

*Big codebase, lots of Claude calls. Can Claude tell me what a move to Claude Opus 5.6 would break, and leave my files alone while it looks?*

Yes. Give Claude this command:

```text
/claude-api list what breaks moving to claude-opus-5-6. Don’t edit code.
```

The first sentence asks for a list of whatever would break in a move to `claude-opus-5-6`. The second tells Claude to make no changes, so the result is a report that you can read before deciding anything. When you're ready to make the updates, follow the Claude Opus 5.6 migration guide.